**Found `<use_parallel_tool_calls>` tags in a codebase I inherited. What are they?**

They sit in our Claude API system prompt. Some special API syntax?

**Answer:** They are prompt text. The tags wrap the stronger system prompt for parallel tool use on Claude 4 and later models, recommended when the default isn't sufficient. Compare yours with the full wording:

```text
<use_parallel_tool_calls>
For maximum efficiency, whenever you perform multiple independent operations, invoke all relevant tools simultaneously rather than sequentially. Prioritize calling tools in parallel whenever possible. For example, when reading 3 files, run 3 tool calls in parallel to read all 3 files into context at the same time. When running multiple read-only commands like `ls` or `list_dir`, always run all of the commands in parallel. Err on the side of maximizing parallel tool calls rather than running too many tools sequentially.
</use_parallel_tool_calls>
```

The line "Prioritize calling tools in parallel whenever possible" states the preference, and the closing sentence tells Claude to err toward more parallel calls.